**The `mcp_oauth` auth type in Managed Agents vaults (Ruby SDK)**

`type: "mcp_oauth"` marks a vault credential as an OAuth credential for an MCP server in Claude Managed Agents. It goes in the `auth` hash given to `client.beta.vaults.credentials.create`. Beside it sit `mcp_server_url` (the server's address), `access_token`, `expires_at` (a timestamp) and a nested `refresh` hash.

```ruby
auth = {
  type: "mcp_oauth",
  mcp_server_url: "https://mcp.slack.com/mcp",
  access_token: "xoxp-...",
  expires_at: "2026-04-15T00:00:00Z",
  refresh: {
    token_endpoint: "https://slack.com/api/oauth.v2.access",
    client_id: "1234567890.0987654321",
    scope: "channels:read chat:write",
    refresh_token: "xoxe-1-...",
    token_endpoint_auth: {type: "client_secret_post", client_secret: "abc123..."}
  }
}
```